**Q: I keep hearing about Claude Design. What is it, and what would I use it for?**

Claude Design is Anthropic's product for turning an idea into a visual. You describe what you need, and Claude builds a first version that is on brand. From there you refine it, share it, or hand it off to the other tools you use. Anthropic's product page frames your role this way: "You're the designer, start to finish."

Two of the uses listed on that page show the range. One is turning a proposal into an on-brand one-pager for a prospect without waiting on a design queue. The other is turning a rough idea into a clickable flow that your team can react to before anyone writes a spec.